**How long does a Messages API message thread last? Could a user resume one the next day, and which platforms have them?**

A next-day resume won't work. A message thread, which keeps a conversation on the server so later requests send only new messages, expires 5 minutes after its last request. It is deleted no more than 1 hour after its last use. Those are two separate clocks, and the 5-minute expiry is the one to plan request timing around.

Message threads are in beta with the `message-threads-2026-08-12` beta header. They are available on the Claude API, Claude Platform on AWS, Claude Models on Google Cloud (Anthropic managed), and Claude in Microsoft Foundry.